Whenever a menu-costing agent halts at its spending limit, a restaurant-software developer wants to text the chef the amount spent. His workaround fetches the session again after the halt to find the number.

The event stream already carries it. In Claude Managed Agents (beta, header `managed-agents-2026-04-01`), a session that reaches its budget, the hard spend ceiling set at creation, emits events in this order:

1. `session.thread_status_idle` with `stop_reason` `budget_reached`, as each thread pauses.
2. `session.usage`, holding cumulative usage and list cost, the total at public list rates.
3. `session.status_idle` with `stop_reason` `budget_reached`.

The usage event always comes immediately before that final idle event. The handler can keep the latest `session.usage` it has seen and send its list cost, reported in whole cents, when step 3 arrives. A thread whose last request both crosses the cap and completes its turn reports `end_turn` in step 1 instead.